**Which Claude Cowork plugin fits people-operations work**

Recruiting candidates, onboarding new hires, running performance reviews, analyzing compensation, and giving policy guidance all fall under people operations. A person who wants Claude Cowork to help streamline that set of tasks can add one plugin that covers all five areas. It is named Human Resources, and /org-planning and /people-report are among the skills it brings along.